The buy-list gate is the first approval point in the `restock` skill of Anthropic's Small Business plugin. It tells Claude to show the total dollars and the count of items about to stock out before anything is drafted. The owner then approves the list, trims it, or changes quantities. Every line carries its velocity, days of cover, lead time, quantity, and cost, so that the decision takes a minute instead of a rebuild.